Anthropic's directory is one destination for a plugin you built for Claude Code. You submit the plugin, and it must pass review before anyone can get it from there. After approval, people can add the plugin on claude.ai and in Cowork, and it reaches Claude Code through their account. The same plugin folder installs on claude.ai and in Cowork with a different subset of components than in Claude Code.